**I clicked to add a connector in the Claude desktop app and my web browser opened instead. Is that supposed to happen? And another connector didn't ask me to log in at all.**

Both are normal. When you add a connector, Claude takes you to the sign-in page of the service you're linking. From the Claude desktop app, that page opens in your browser. On claude.ai, it opens in the same browser tab. Sign in there, review the access Claude asks for, and approve it.

The second connector is presumably one that doesn't use sign-in. Such a connector connects as soon as you select the button (**Connect to Claude** or **Add**), and there is no page to visit.